**Where the answers from a batch actually are**

A research assistant named Wen checked on a bulk job of survey summaries sent to Claude. The reply showed dates, a status and some counts, but none of the summaries. She wondered whether the output had been lost.

Nothing is missing. In the Claude API's Message Batches API, the Retrieve a Message Batch endpoint (`GET /v1/messages/batches/{message_batch_id}`) returns a `MessageBatch` object that points to the results. To get them, Wen makes a second request, to the URL given in the `results_url` field of that response. An example value looks like this:

```json
"results_url": "https://api.anthropic.com/v1/messages/batches/msgbatch_013Zva2CMHLNnXjNJJKqJ2EF/results"
```

In that example the URL is the batch's own path followed by `/results`. Wen's script reads the field from the response and requests that address.